A school administrator asks a developer for a record of when each online lesson began and finished and who attended. The Zoom plugin's webhook example in anthropics/knowledge-work-plugins handles the four Zoom events this needs, switching on the event name for meetings the server tracks: `meeting.started`, `meeting.ended`, `meeting.participant_joined` and `meeting.participant_left`.

Each case logs a line and leaves a comment where custom logic goes. The two participant cases are marked for tracking and updating attendance. The end case also cleans up by removing the meeting from `trackedMeetings`, the Set of followed meeting IDs:

```javascript
case 'meeting.ended':
  console.log(`🏁 Meeting ended: ${payload.object.topic}`);
  // Handle meeting end, cleanup
  trackedMeetings.delete(meetingId);
  break;
```

After that deletion, later events for the same meeting are ignored unless it is fetched and tracked again.